Priya, an associate at a private equity firm, keeps two windows side by side all afternoon. She copies revenue figures out of a seller's email, pastes them into her valuation spreadsheet, then opens the attached letter of intent and scrolls back through the thread to remember what was agreed.

Claude for Outlook, the add-in for Pro, Max, Team, and Enterprise plans, removes that copying. It shares context with Claude for Excel, Claude for PowerPoint, and Claude for Word, which lets Claude work across her open Office apps within one conversation. Priya can have the numbers from the email pulled into the Excel model she has open. She can also open the attached letter of intent in Word with the email thread already loaded as context. Working across the apps has its own setup, described on the Claude docs page "Work across M365 apps."